**Choosing a cloud for a multiagent project. Which platforms run it, and is anything missing on any of them?**

Multiagent orchestration, the Claude Managed Agents feature that lets one agent coordinate others within a session, is offered in four places: the Claude API, Claude Platform on AWS, Claude Models on Google Cloud (Anthropic managed), and Amazon Bedrock. Its status is beta for every model, and requests need the `managed-agents-2026-04-01` beta header. Bedrock is the one with restrictions. There, an agent's `multiagent` block accepts only the `coordinator` type, so `multiagent_20261001` is out, and advisor models aren't available. If the project depends on workflow runs or an advisor, pick one of the other three. Claude Platform on AWS and Amazon Bedrock are separate offerings, so check which one you mean.